**Q: I'm adding the advisor tool to a Messages API request. There seem to be two `model` fields. Which one is which, and can I put any two models there?**

The top-level `model` field names the executor, the faster model that does the task. The `model` field inside the advisor tool definition names the advisor, the model the executor consults mid-generation. This Python tool definition makes Claude Opus 5.6 the advisor:

```python
tools = [
    {
        "type": "advisor_20260301",
        "name": "advisor",
        "model": "claude-opus-5-6",
    }
]
```

You can't combine models freely. The executor and advisor have to be a valid pair, and an unsupported combination gets a `400 invalid_request_error` naming the pair. The advisor tool is in beta and uses the `advisor-tool-2026-03-01` beta header.